When sessions in a Slack channel start somewhere unexpected, trace how Claude Tag chose where to run them. Look for an environment or runner pool on the closest scope, such as the channel or workspace, and for a channel rule that matches the channel, keeping in mind that a rule's environment doesn't reach Slack Connect or channel-only access channels. If neither a scope nor a rule supplies one, the fallback is the organization's default environment.